Tickets arrive from two subsidiaries of a retail group: staff say their company login for Claude has stopped working. Oksana, the on-call identity engineer, knows a colleague deleted a connection he thought was unused, but she doesn't know how many domains depended on it.

Claude's Compliance API activity feed gives her the list. She requests the deletion record:

```
GET /v1/compliance/activities?activity_types[]=org_idp_connection_deleted
```

In the `org_idp_connection_deleted` activity, `unrouted_domains` is an optional array of strings. It names the verified domains whose single sign-on was routed through the deleted identity provider connection. Those domains no longer route anywhere. Oksana confirms she has the right record from `display_name`, the connection's name at the time of deletion, then uses `unrouted_domains` to see which domains were affected, including any whose staff have not yet filed a ticket.